During a key-rotation exercise at a sports-highlights startup, someone disables the encryption key of the organization's default workspace. For the rest of the day, the server that receives Anthropic's notifications gets nothing of any kind, and the developer wonders how to keep an eye on the storage bucket.

This is a known gap in organization webhooks, a Claude API beta (header `webhooks-2026-10-07`). When the default workspace's encryption key fails, and that key encrypts the endpoint's name, description or signing secret, every event might be missed until the key works again. That includes the key's own `external_key.failed` and both customer-owned storage events.

The bucket's `status.healthy` field stays up to date throughout. The developer reads it with an Admin API key or an `org:admin` token:

```http
GET /v1/organizations/external_storage/{external_storage_id}
anthropic-beta: efs-2026-10-01
```

The value reflects the latest daily check that reached a result.